Tools set up for programmatic tool calling on the Claude API, meaning those that allow a code execution caller, appear to Claude's code as async Python functions. Each one accepts a single dict of arguments and returns a string holding the text of the `tool_result` you send back. Being async, they can run in parallel through `asyncio.gather`:

```python
west, east = await asyncio.gather(
    query_database({"sql": "<sql>"}),
    query_database({"sql": "<sql>"}),
)
```

The code execution tool must be version `code_execution_20260120` or later.